The operations director of a family-owned machine shop assumes that linking her unsupported business software to Claude means a development project, passwords pasted into a chat, and reports that must be rebuilt afterward.

Claude for Manufacturing's `custom-connector` skill, which connects systems the plugin does not support, begins by checking whether the vendor already ships an MCP server. The plugin's README says that most of the time a vendor does, so nothing needs building and an admin only has to turn it on. That check comes first, not last.

Whatever the skill reaches is mapped onto the same dataset that every other skill already reads, so nothing downstream changes. Credentials never touch the conversation. Before handing the connection over, the skill also tells her exactly how it will eventually break.